**Q: Oops. At the end of my Claude Academy course a feedback form popped up and I closed the tab without filling it in. I'm guessing you need to submit that to get the badge?**

No, the form and the badge are unrelated. Claude Academy issues the completion badge at the moment you pass the final required quiz, which comes before any feedback step. Closing the form unsubmitted costs you nothing.

Look on the Your learning page, where the badge should already be listed. If it's absent, which can happen when Academy couldn't pre-fill your name, open the course and claim the badge there. Your quiz passes are stored.